`inference.gateway.streaming` is the setting in self-hosted Claude Managed Agents to change when an `anthropic-messages` model gateway rejects streaming. Set it to `false` in that case. The check is part of upgrading from release 0.16.0 or earlier with a model gateway on the route from your server to the inference provider. If such a gateway refuses streaming and the setting isn't `false`, model calls from the new release can fail.